Lena has decided that her publishing company's research tool needs several agents. Her open question is where to draw the lines between them.

Anthropic's October 22, 2026 article "Building agents: When to fold subagents into your main agent loop" advises teams on the multi-agent route to start with the simplest pattern that could work, such as generator-verifier or orchestrator-subagent. It then says to divide by context. Each subagent, an agent with its own context window, tools, and instructions, should get a piece of work that needs little from the rest of the system and should hand back a compact result. Good candidates are independent research paths, separate components with clean interfaces, or black-box verification. Splitting by problem type has a cost: the agents engage in a "telephone game," passing information back and forth, and each handoff degrades fidelity.